The `explanation` field of `span.outcome_evaluation_end` gives the grader's verdict in text. In Claude Managed Agents (beta), this event closes one evaluation of an outcome, a task scored against a rubric. The event also has its own `id` and a `processed_at` timestamp, shown in this excerpt:

```json
{
  "type": "span.outcome_evaluation_end",
  "id": "sevt_01jkl...",
  "result": "satisfied",
  "explanation": "All 12 criteria met: revenue projections use 5 years of historical data, ...",
  "processed_at": "2026-03-25T14:03:00Z"
}
```